One workspace having records of Anthropic personnel's access to data says nothing about its neighbors. In the organization carrying Enterprise Frontier Safeguards (EFS) customer traffic, the recording feature switches on for a single workspace at a time, and the change is permanent. Other workspaces receive records only if the feature is already on organization-wide. The feature is Access Transparency in the Compliance API, and it behaves this way on Claude Platform, Claude Platform on AWS, and Claude Models on Google Cloud (Anthropic managed).